**Q: So I pointed our Claude apps gateway at `https://example.okta.com`, and the email and groups just aren't showing up. What did I miss?**

That issuer is Okta's org authorization server, whose id_token can leave out `email` and `groups`. Set `oidc.userinfo_fallback: true` so the gateway can get those claims from the userinfo endpoint.

Groups need two more changes. Add `groups` to the requested scopes, and allow your groups in the Okta app's groups claim filter. In `gateway.yaml`:

```yaml
oidc:
  issuer: https://example.okta.com
  userinfo_fallback: true
  scopes: [openid, profile, email, offline_access, groups]
```

These steps apply to the org authorization server. A custom authorization server, such as `https://example.okta.com/oauth2/default`, is instead configured to return the claims in the id_token.